Before touching a fifteen-year-old billing system, Gareth wants to see how Claude Code would approach splitting its largest module. He has been ending every prompt with "don't change anything yet" and hoping that holds.

Plan mode in Claude Code does this job. It is a read-only mode: Claude explores the code, explains it and proposes an approach, but it will not edit files or run commands. Its purpose is to let someone review an approach before allowing Claude to execute it.

Gareth can toggle to it with Shift+Tab, or enter it directly with `/plan`, optionally adding a task description:

```
/plan split the invoice module into smaller files
```

Since plan mode runs no commands and makes no edits, he switches out of it once the proposal looks right.